A Claude user who wants to study vendor adoption, pricing, and switching trends can find those subjects in Ramp Rate. Someone asking instead how businesses are spending on AI would turn to the AI Index. Ramp Rate and the AI Index are both included in Ramp Data, the corporate spend data that Claude users access through the Ramp Data MCP, listed as a plugin in the Claude marketplace.